**Cross-Source Consistency in the discover-brand skill**

Cross-Source Consistency is the fifth ranking factor in the discover-brand skill of Brand Voice, a Tribe AI plugin for Claude Cowork, and it has a weight of 10%. It measures whether a brand element is corroborated by other discovered materials, and corroborated elements rank higher. An element found in 3 or more independent sources scores 1.0. One found in 2 independent sources scores 0.7, one that appears in 1 source only scores 0.4, and one contradicted by another source scores 0.1.